**I assumed I'd need one API request per page when feeding a multi-page PDF to Claude as images. My earnings statement has several pages, so is that several calls?**

No. The Claude Cookbook recipe "Using Haiku as a sub-agent" (March 13, 2024) puts every page of one PDF into a single user message for Claude Haiku 5.5. The image blocks come first and the text prompt comes last. In Python, the list of page blocks is unpacked with `*`:

```python
messages = [{
    "role": "user",
    "content": [
        *[
            {"type": "image", "source": {"type": "base64", "media_type": "image/png", "data": png}}
            for png in base64_encoded_pngs
        ],
        {"type": "text", "text": haiku_prompt},
    ],
}]
```

`base64_encoded_pngs` is the list of encoded page images, and `haiku_prompt` is the extraction prompt. The recipe makes one call per PDF.